Wanting more clients, the owner of a small bookkeeping practice is pricing out a new ad campaign. Plenty of people already contact him, yet many vanish somewhere between first inquiry and signing. He hasn't looked at where.

A funnel is the series of stages a prospect passes through on the way to becoming a customer. The gotchas file for the growth-pulse skill, part of Anthropic's small-business plugin in the anthropics/knowledge-work-plugins repository, says the stage where the funnel loses the most is usually the highest-value finding available. It is also almost always cheaper to fix than any new campaign.

The finding tends to get buried because it isn't a headline number. The file's bad example is a report that leads with revenue and channel mix and mentions stage conversion only in a bullet halfway down.